Wei is building an admin dashboard for a nonprofit and needs to define the top-level shape of the reply that says where a Claude Tag Bundle is attached in Slack. He had guessed it would be a bare array.

The reply is an object. The beta List Bundle Targets endpoint of the Claude API, `GET /v1/organizations/claude_tag/bundles/{bundle_id}/targets`, returns two fields. The first, `data`, is an array of `BetaClaudeTagBundleTarget` objects. These are the Bundle Targets on the current page, newest first, each one an organization-owned Slack channel or workspace the Bundle is attached to. The second, `next_page`, is either a string cursor for the next page or null on the last page. Wei's type definition therefore needs an array under `data` and a nullable string under `next_page`.